A developer at a greeting-card app has added an open-source image library, licensed a new typeface and built a public gallery where customers post their designs. She asks which of these needs a lawyer's eye.

All three come under the IP (intellectual property) category of the Eight-Category Launch Review Framework in Anthropic's `product-legal` plugin (anthropics/claude-for-legal). The key question is "Any third-party code, content, or potentially infringing output?"

New open-source dependencies are checked for license compatibility. Some copyleft licenses create obligations inconsistent with a proprietary product, so the specific license is researched. Third-party content, such as stock images, fonts and datasets, is checked too. So are features whose output could infringe, such as AI generation or user uploads displayed publicly.

The category is auto-skipped when there are no new dependencies, no content generation and no user uploads, a condition her release doesn't meet.